**How do I tell whether my `cma-server-admin login` needs `-listen`, and with what value? Self-hosted Claude Managed Agents, developer side.**

Ask your administrator which redirect URI is registered for the login application in the identity provider. That URI decides the flag:

| Registered redirect URI | Used with | Flag to add |
| --- | --- | --- |
| `http://127.0.0.1/callback` | The standard setup | None |
| `http://localhost/callback` | Microsoft Entra ID | `-listen localhost:0` |
| A fixed-port URI such as `http://127.0.0.1:8123/callback` | Providers that require the port in the URI | `-listen 127.0.0.1:8123` |

The port `8123` is an example, and your flag should match the port that was registered. Add the flag to the usual command, which runs from the top of the extracted archive:

```bash
./cma-server-admin login https://cma.example.com
```